**`limit` on the cost endpoint is not always a row ceiling**

`limit` sets the page size in Claude Platform's beta Usage and Cost Analytics API, with one exception on `GET /v1/organizations/analytics/cost`. It doesn't apply to the `cost_type` and `token_type` dimensions, which split rows by kind of cost and kind of token. When `group_by[]` contains either one, a page can hold more rows than the `limit` value that was sent.